A failed `helm upgrade` can come from a sandbox values file that sets `egress.mode: gateway` without naming the server's two Services. This affects self-hosted Claude Managed Agents deployments on Kubernetes whose first install was 0.15.0 or earlier. The correct names depend on `earlierNames`, the setting that controls whether objects keep their original names. If it is `false`, each such file needs:

```yaml
egress:
  gateway:
    serverService: cma-server
    serverEgressService: cma-server-egress
```

If it is `true`, put `cma-onprem` in `serverService` and `cma-onprem-egress` in `serverEgressService`.